Suppose a tool-calling agent runs on Claude Haiku 4.5 through the Messages API on Microsoft Foundry (hosted on Azure), and its developer wants it to reason about each result before acting again. That takes the deprecated extended thinking together with the beta, because Claude Haiku 4.5 interleaves in no other way. This behavior is called interleaved thinking, and on the Azure-hosted platform Claude Haiku 4.5 stands alone in having it as a beta.